**Leaving the Development Partner Program**

The Development Partner Program lets an enrolled organization leave at any time. The program is Anthropic's optional arrangement for sharing Claude Code sessions to improve its services, including model training. One condition outlasts the departure: data that the organization provided while it was enrolled is still stored by Anthropic for up to two years.